**Coding with Claude in a terminal or IDE**

A developer who spends the day in a terminal and an IDE may want Claude there too, working on code as an agentic tool. Other Claude products cover other places, such as Slack channels or the Microsoft 365 Office apps. For coding with Claude in the terminal and the IDE, the product is Claude Code.